**Getting an executor to consult its advisor**

To encourage a consultation with the Claude API's beta advisor tool, ask for it in the prompt when the executor (the model the request runs on) is Claude Opus 5.6 or 5.5, Claude Sonnet 5.6 or 5.5, Claude Fable 5.2 or 5.1, or Claude Mythos 5.2 or 5.1. Their IDs are `claude-opus-5-6`, `claude-opus-5-5`, `claude-sonnet-5-6`, `claude-sonnet-5-5`, `claude-fable-5-2`, `claude-fable-5-1`, `claude-mythos-5-2` and `claude-mythos-5-1`. Prompt wording is the route because none of these models can be compelled by a request parameter to call the advisor model: each one rejects forced `tool_choice`.